**Engineer or Owner: who verifies the tunnel's certs and tokens?**

*Claude Enterprise MCP tunnel, possible compromise. I run the cluster. Is the whole verification on me?*

No, two people share it. As the engineer who runs the tunnel stack, you write down the certificate authorities (CAs) that should be on the tunnel, identified by fingerprint, and you hand that list to an Owner (Owner or Primary Owner). The Owner opens the tunnel's page, compares **Certificates** with your list, and checks each token.

There is one overlap. When you add CAs that a proxy might still serve but that the fingerprint command doesn't print, the Owner helps, because one of those cases depends on whether a printed fingerprint appears under **Certificates**.